**I picked several plugins to install together in Claude Code. One was refused, and another that depends on it failed. How do I fix this?**

The refused plugin has a `headersHelper`, a command that produces HTTP headers for its archive download. Claude Code refuses such a plugin when it's installed as part of a bulk install, from a plugin suggestion, or as another plugin's dependency, and it directs you to that plugin's own view in `/plugin`.

The other plugins in a bulk install still install. The exception is a plugin that depends on the refused one: it fails until you install the refused plugin by itself. Open the refused plugin's view in `/plugin`, accept the command it shows, and then install the dependent plugin again.